Keeping an agent's drafts intact across switches in Zoom Contact Center depends on separating data per engagement. The last three steps of the Zoom plugin's recommended pattern describe how: save drafts and workflow state for each engagement, bring up the target engagement's state whenever the context switches, and finalize or clear an engagement's data at its end state. The identifier that keys this storage is `engagementId`.